"Behavior Changed After Release" is the last symptom in "Common Drift and Breaks", the Contact Center troubleshooting guide of the Zoom plugin for Claude. The guide attributes such a change to three likely causes. A minimum version enforcement date may have been reached. A deprecated callback may have been removed or changed. The SDK may have new defaults in channel behavior.